Sixteen "get" tools are listed for working with Global Burden of Disease data in Claude. Three names end in "trend": `get_cause_trend`, `get_child_mortality_trend` and `get_multi_location_trend`. Two end in "burden": `get_cause_burden` and `get_injury_burden`. The remaining eleven are `get_life_expectancy`, `get_le_decomposition`, `get_hale`, `get_mortality_probability`, `get_mmr`, `get_population`, `get_fertility`, `get_etiology`, `get_impairment`, `get_percent_change` and `get_actual_vs_expected`. The list appears on the Claude marketplace page for IHME GBD, the connector for the Institute for Health Metrics and Evaluation's study.